**Q: I gave Claude a search tool through the API and it calls it for things it already knows. I left tool_choice on auto. Is there a setting that calms it down?**

Work on your prompt. In the Claude API, `tool_choice={"type": "auto"}` lets Claude decide whether to call any of the tools you provide, and it is the default behavior when tools are present. In that mode Claude can often be over-eager to call tools. The Claude Cookbook "Tool choice" notebook (published May 15, 2024), whose examples run on Claude Haiku 5.5 (`claude-haiku-5-5`), gives this warning and recommends spending time on a detailed prompt that helps Claude determine when to call a tool and when not to. Its web search example includes this line in the system prompt: "Only search the web for queries that you can not confidently answer."